One letter held back until the 45-day deadline is the outcome to avoid when answering a Data Subject Access Request. Most regimes expect, and some require, that receipt be acknowledged promptly and apart from the full answer. Claude is therefore told to draft an acknowledgment letter and a substantive response letter as separate documents. The instruction is Step 5 of `dsar-response`, a skill in Anthropic's privacy-legal plugin.